Hundreds of leases, surveys and contracts have piled up in a property analyst's Ideals data room, and she needs to organise them, skim them and clear out duplicates. The Ideals plugin for Claude lists nine document and folder tools that bear on this work. For folders there are create_folder, create_folders and get_folder_documents. For working with documents there are copy_documents, download_file, get_document_summary and export_document_index. Removal has two separate tools, delete_documents and delete_documents_from_recycle_bin. The plugin's marketplace listing says users can build project structures and search and summarise documents through natural conversation in Claude, without switching tools. For the analyst, the folder tools match the organising, get_document_summary matches the skimming, and the two delete tools match the clean-up.